Mei-Ling manages operations at an architecture firm where each studio pays its share of software bills. She has been splitting the Claude bill evenly by headcount, and the lighter users object. She asks a developer for figures by person instead.

The developer uses the two user-level report resources in the Anthropic Python SDK's beta analytics namespace, `user_usage_report` and `user_cost_report`:

```python
analytics = client.beta.organization.analytics
usage = analytics.user_usage_report.list(**params)
cost = analytics.user_cost_report.list(**params)
```

`client` is the SDK client and `params` holds the request parameters. For consumption, the request is GET /v1/organizations/analytics/user_usage_report and the result is `SyncReportPageCursor[BetaAnalyticsUsageUsersItem]`. For spending, the request is GET /v1/organizations/analytics/user_cost_report and the result is `SyncReportPageCursor[BetaAnalyticsCostUsersItem]`.

The word order differs between resource and type: the resources begin with `user_`, while the item types end in `UsersItem`.